Lean staffs efficiently handling operations that once needed large teams, while keeping performance at a human level, is the client-side outcome Anthropic describes in one of its customer stories. The clients in question were those using Advolve, an AI-native digital marketing company whose platform is orchestrated by Claude. Anthropic characterized this change for clients as even more dramatic than Advolve's own growth.